**Q: Steps in the validate-data workflow? Data Analyst plugin, anthropics/knowledge-work-plugins.**

A: The validate-data skill, which reviews an analysis before it goes to stakeholders, gives Claude eight steps in this order:

1. Review methodology and assumptions.
2. Run the pre-delivery QA checklist.
3. Check for common analytical pitfalls.
4. Verify calculations and aggregations.
5. Assess visualizations.
6. Evaluate narrative and conclusions.
7. Suggest improvements.
8. Generate a confidence assessment.

The checklist in step 2 covers data quality, calculation, reasonableness and presentation checks. Step 5 applies if the analysis includes charts. Step 8 rates the analysis on a three-level scale, from ready to share down to needing revision.